Three people make up the whole engineering staff of a veterinary appointment-booking service built on Claude Platform on AWS. They need Anthropic's list for onboarding clinics into its safeguards program, and nobody wants to write a download job for a file this week.

They can ask a person for it. The file is the Enterprise Frontier Safeguards (EFS) eligibility list, and a company offering EFS on Claude Platform on AWS or Claude Models on Google Cloud (Anthropic managed) has two ways to obtain it. One is an API download from a Claude Platform organization that is approved to offer EFS and has accepted the EFS terms. The other is to have the company's Anthropic account team send the file. The second route suits this team: they contact their account team and request the eligibility list, with no API call involved.